**Q: Room systems, phone callers, YouTube streaming: what handles these in the Zoom Meeting SDK?**

Each has its own Windows-only interface under the meeting service, according to the singleton hierarchy guide in the Zoom plugin (anthropics/knowledge-work-plugins).

H.323/SIP room system integration goes through `IMeetingH323Helper`, obtained with `GetH323Helper()`. Phone participants are handled by `IMeetingPhoneHelper`, obtained with `GetMeetingPhoneHelper()`, which covers PSTN dial-in and dial-out. Streaming belongs to `IMeetingLiveStreamController`, obtained with `GetMeetingLiveStreamController()`, which streams to YouTube, Facebook or a custom RTMP destination. Although two of these are named "Helper", all three sit at Level 2 of the SDK's hierarchy, directly beneath `IMeetingService`.